**Forward or back: the two exits from an overlapping Compose change**

While a no-gap change to an MCP tunnel in Claude Enterprise is under way, a single Docker Compose host carries two projects started from one directory. The shell variable `OLD` names the original and `NEW` names its replacement. One of them gets removed, and the checks on the new proxy, the new tunnel client and the test tool calls decide which.

**Exit back, when any of those checks fails.** The new project goes:

```bash
docker compose -p "${NEW:?}" down
```

Run this before making another attempt. The files need attention too, with no delay: restore them or repair the edit. The original project reads from the same directory, so it would pick up a faulty edit at its next restart.

**Exit forward, when every check has passed.** The old project goes:

```bash
docker compose -p "${OLD:?}" stop tunnel-client && docker compose -p "${OLD:?}" down &&
  sed -i."${NEW:?}" '/^COMPOSE_PROJECT_NAME=/d' .env && rm ".env.$NEW" &&
  printf '\nCOMPOSE_PROJECT_NAME=%s\n' "$NEW" >> .env && unset OLD NEW
```

The chain opens by stopping the old tunnel client, which takes no new requests and gives its open calls up to 60 seconds to end. It continues by removing the old project and writing the replacement's name to `.env`.

| | Back | Forward |
|---|---|---|
| Project removed | `NEW` | `OLD` |
| The edit | Undone or corrected immediately | Kept |
| `COMPOSE_PROJECT_NAME` in `.env` | Not touched by the command | Set to the new project's name |

To confirm a forward exit, run `docker compose ps`. It needs no `-p` option, and the containers that it lists belong to the new project.